Ten percent of the base input price is the general rate for reading cached prompt tokens on Claude Platform, but eight models are exceptions. The rate drops to 5% for versions 5.6 and 5.5 of Claude Opus and of Claude Sonnet. It drops further, to 2.5%, for versions 5.2 and 5.1 of Claude Fable and of Claude Mythos. A budget that assumes 10% for prompt caching reads on Claude Fable 5.2 overstates that cost fourfold.